GitHub's Copilot team ships Claude to millions of developers, according to Anthropic's Code with Claude session page for a talk on building on Claude at GitHub scale. The team delivers Claude through four Copilot surfaces: chat, the CLI, the coding agent and code review. The same page describes the Copilot team as having become one of the most demanding users of the Claude Platform.